**Capability ladder for self-hosted workers**

Requirements for a self-hosted Claude Managed Agents environment tend to grow in steps, and each step has a matching worker arrangement.

**Rung 1: built-in tools only.** `ant beta:worker poll` serves `bash`, `read`, `write`, `edit`, `glob` and `grep`. The list cannot be changed.

**Rung 2: the same tools from your own code.** In TypeScript, import the class with `import { EnvironmentWorker } from "@anthropic-ai/sdk/helpers/beta/environments"` and run the always-on loop. `ctrl` below is an `AbortController` that your SIGTERM and SIGINT handlers abort.

```typescript
const client = new Anthropic({ authToken: environmentKey });

await new EnvironmentWorker({
  client,
  environmentId,
  environmentKey,
  workdir: "/workspace",
  signal: ctrl.signal
}).run();
```

Left like this, the worker runs the built-in toolset.

**Rung 3: memory stores.** The CLI worker alone falls short without failing: the session runs, `/mnt/memory/<store-name>/` shows the agent nothing, and nothing is synced back. A team that wants to keep the CLI poller leaves `ant beta:worker poll --on-work` on the host and runs the SDK worker's `handle_item()` (`handleItem()` in TypeScript) inside each per-session sandbox.

**Rung 4: custom tools.** Only the SDK reaches this rung. `AgentToolContext(workdir=, client=, session_id=)` is combined with `betaAgentToolset(env)`, or `beta_agent_toolset(env)` in Python, and the tools that result are handed to `tool_runner()`, the lower-level entry point. Tools can be added or swapped out this way.

**Rung 5: `auto` or `always_ask` on a custom tool.** This step has a prerequisite. The SDK serving that tool must be upgraded before either value is set on it.